Every response from the Messages API passes through your code before an automated tool loop makes its next call. That window lets you examine what Claude said and adjust what gets sent next. What you do there decides the next step: if you changed the message history, nothing is appended for you, and your version of the state is used without alteration. In the Claude SDK tool runner, which is in beta, this window is the loop body, and the runner performs its check as soon as the body returns.